**Our app uses the same code execution container every single day. That keeps pushing its expiry back, doesn't it?**

It doesn't. A container, the sandbox where the Claude API's code execution tool runs commands and stores files, expires 30 days after it was created. The clock starts at creation, so a container your app touches daily reaches the deadline on the same date as one left alone.

After that point the container is gone for good. A request that still names its ID in the top-level `container` parameter returns an error, and nothing is restored. To recover, send the same request again with the `container` parameter removed. Claude then works in a new container, and the response's `container` object gives you the new `id` to store.